**Q: My understanding is that Claude's scan of skills and plugins isn't running unless it's been turned on. Correct? Also, where does it apply?**

That's correct as of the announcement. When Anthropic described skill and plugin security scanning in the Claude changelog on August 6, 2026, the feature was in beta and off by default, so an Enterprise plan did not get the scans until the feature was switched on. It applied in three places: Claude, Claude Cowork, and Enterprise plugin marketplaces. The scanning is an automatic check of third-party skills and plugins for malicious content, triggered by an upload or an edit, and it is offered on Enterprise plans.